The token handler at an e-commerce returns platform crashes on some agent requests because it treats the agent's name as a required field. Other requests show a name cut short.

Both outcomes are normal for workload authorization grants, the short-lived JWTs that identify agents in Claude Managed Agents (beta, available by request). Three claims come from the customer and can be missing:

- `nickname` is the agent's name, truncated to 64 characters.
- `scope` is the scope configured on the customer's credential, if any.
- `aud_tenant` is the server operator's identifier for the customer's account, such as `acme-prod`, if the credential includes one.

The parser should tolerate their absence. A server that uses `aud_tenant` must still reject a grant without it, and must check that the named account belongs to the customer that `iss` identifies. Authorization shouldn't rely on `nickname`.